Minutes Conversation Memory, a local meeting-memory plugin in the Claude marketplace, treats two kinds of reads differently. Cross-meeting relationship answers are rebuilt from bounded live snapshots that policy has authorized. Compatibility-only reads of derived insights and annotations, by contrast, still fail explicitly, and the listing says they will do so until their source provenance can be revalidated.